**Decision guide: controlling keyless Console sign-in for Claude Code**

A keyless sign-in stores an OAuth token as an Anthropic profile rather than creating a Claude Console API key. Three controls affect it, with different reach.

**To make keyless sign-ins fail for the organization**, turn off **Allow signing in to apps without an API key** on the Console organization's Security page, which takes the Admin role. First check that **Allow creating new API keys** is on and that each developer holds a role that can create keys, since both are needed to keep signing in. This control reaches beyond Claude Code: `ant auth login` and Claude Desktop sign-in with a Console account stop working, so those users need API keys.

**To remove the option from the login screen on managed machines**, deploy `forceLoginOrgUUID` in managed settings through device management tooling, set to the Console organization ID from platform.claude.com/settings/organization. Any settings file that sets this key removes the keyless option in the sessions it applies to. Assign key-creating roles beforehand, because a developer without one can't sign in to Console at `/login` afterward. Developers can still use an Anthropic profile they already have or create one with `ant auth login`.

**Setting only `forceLoginMethod` to `"console"`** is weaker. A developer can retry a failed sign-in and then choose the keyless option.

**To restrict which Console organization is used**, don't count on `forceLoginOrgUUID`. A single Console ID pre-selects that organization on the sign-in page, but Claude Code doesn't check a saved Console credential's organization at startup, and anyone already logged in stays logged in. A saved Console API key can still be blocked on a machine that also requires the gateway sign-in or in a session that selects a cloud provider.